**How do I hand CLI flags to Claude in the base action, and where do Claude Code settings go?**

The Claude Code Base Action (`anthropics/claude-code-base-action`) has a separate input for each. Command-line flags belong in `claude_args`, whose contents are passed directly to the Claude CLI as additional arguments. Claude Code settings belong in `settings`, which accepts either an inline JSON string or a path to a settings JSON file. Both inputs are optional and default to an empty string.

This step uses a settings file and restricts the allowed tools through a CLI flag:

```yaml
- name: Run Claude Code with settings file
  uses: anthropics/claude-code-base-action@beta
  with:
    prompt: "Your prompt here"
    settings: "path/to/settings.json"
    claude_args: '--allowedTools "Bash(git:*),Read,Glob,Grep"'
    anthropic_api_key: ${{ secrets.ANTHROPIC_API_KEY }}
```